**No prompt in auto and bypass modes, no loading in `dontAsk` mode**

An administrator who sets `allowUnsandboxedCommands: false` or `allowManagedDomainsOnly` in Claude Code's managed settings should not expect either one to bring up a question before Claude-written mods turn on in auto or bypass mode. Since Claude Code 2.1.321, released November 9, 2026, those two modes turn on the mods Claude writes without asking. The mode where such mods stay unloaded is `dontAsk`.